**Q: I'm new to this and find "AI agent" pretty abstract. Could you walk me through what one of Duvo's agents might do in a single run?**

A: Anthropic's case study on Duvo, whose Claude-based agents handle retail and CPG operations, gives an example of what one run might cover. The agent logs into a supplier portal and extracts delivery status for 50 purchase orders. It cross-references that against SAP, identifies discrepancies, and checks contract terms. Next it decides whether to escalate or auto-correct, sends follow-up emails, and logs the outcome. All of these steps happen in one session.